An escape-room company replaced a puzzle and removed the hint agent's note on the old solution. Reviewing the change history afterward, the developer is surprised that entries for the removed note are still there.

That is how Claude Managed Agents memory stores (beta) are designed. This Python call deletes the memory:

```python
client.beta.memory_stores.memories.delete(
    mem.id,
    memory_store_id=store.id,
)
```

It leaves the memory versions alone. These immutable `memver_...` snapshots belong to the store and not to the individual memory, so the audit trail also covers memories that have been deleted. Each version is kept for 30 days after it's written.

Scrubbing sensitive content out of history is a separate operation, redact, on the version endpoints: `client.beta.memory_stores.memory_versions.redact(version_id, memory_store_id=store.id)`. It preserves who did what and when. The current head of a live memory can't be redacted until a newer version is written or the memory is deleted.